**Q: Minimum code to start sharing my screen in Zoom Video SDK for Web?**

Three steps, as shown in the screen-share guide of the partner-built Zoom plugin for Claude. Get the media stream from your Video SDK client, pick an element that will render the preview of what you are sharing, and pass that element to `startShareScreen`.

```javascript
const stream = client.getMediaStream();

const shareCanvas = document.getElementById('share-canvas');

await stream.startShareScreen(shareCanvas);
```

The preview element can be a canvas or a video element; this snippet looks one up by the ID `share-canvas`. Note that `startShareScreen` is a method of the stream object returned by `client.getMediaStream()`, and the call is awaited.